A teammate who browses vaults on Claude Models on Google Cloud (Anthropic managed) but never modifies them is served by `roles/claude.viewer`, which includes `vaults.list` for `GET /v1/vaults` and `vaults.get`. Making changes calls for `roles/claude.user` or `roles/claude.admin`, granted on the Google Cloud project. Those two are the only predefined IAM roles with `vaults.create` (`POST /v1/vaults`), `vaults.delete` (`DELETE /v1/vaults/{vault_id}`), `vaults.update` and `vaults.archive`, and they hold both read permissions as well.